**We have a Priority Tier commitment. Usage analytics shows plenty of traffic, but cost analytics shows no token cost for it. Bug?**

This is how the Usage and Cost Analytics API (beta) treats committed traffic. Requests served under a Priority Tier commitment are counted on `GET /v1/organizations/analytics/usage`, where they carry `service_tier: "priority"`. On `GET /v1/organizations/analytics/cost`, those same requests contribute zero token cost.

The fee for the commitment won't turn up in another row, because it isn't part of this data at all. A total built from `/cost` therefore omits what you pay for the commitment. To see how much traffic ran under it, query `/usage` grouped by `service_tier` and read the `priority` rows.